An on-call administrator, Yusuf, is paged because the weekly script that clears finished bulk Claude jobs has failed. The log shows only "HTTP 400", which doesn't tell him what went wrong.

The response body can hold more detail. The Claude API's Delete a Message Batch endpoint, `DELETE /v1/messages/batches/{message_batch_id}`, lists two specific error codes, and both come with HTTP status 400:

- `claude_code_key_creator_not_member`
- `organization_on_hold`

Since the two share a status, the status number cannot tell them apart. The code is the value of `error.details.error_code` in the response body, so Yusuf changes the script to log that field.

He also keeps a fallback branch for other failures. These two codes are not the only possible errors, because any Claude API method, including this one, can also return the general HTTP errors.